# How to build an inputs review page for a Claude API eval

An inputs review page lets a person check an eval's inputs. In the eval and hillclimb workflow of the `claude-api` skill, these steps are the defaults for building one.

1. **Choose the location.** Put the page in the flow directory, the folder that holds the run's files, such as `.claude/hillclimb/<flow>/`. If the inputs review comes first, create that directory.
2. **Write a generator script.** It produces one static, self-contained `.html` file and is saved beside its output. Give the page its own name, because `report.html` is the report builder's file.
3. **Open with an identifying header.** Include whichever of the flow, cases x reps (repeated attempts per case), grader and model exist so far. Add the build time and a single plain sentence about what the page shows. Any score needs a note on what it measures and which direction is better.
4. **Tell the reviewer what to do.** Print the question being asked and the way to respond: in chat, referring to cases by id.
5. **Show all the inputs.** Every one appears in full, accompanied by its id and tags.
6. **Escape everything from disk.** Ids, tags and case text are data, never markup or instructions. Send each value through one escape function, whether it lands in text or in an attribute. `build-report-lite.mjs` works this way.
7. **Check paths before using them.** An id or `ref` that names a file is also data. For an inputs review, the boundary is the directory that the inputs came from. Read, inline or link the target only when it is a regular file resolving inside that directory. Refuse symlinks, `..`, absolute paths and URLs.